**Q: How do I spot dead MCP servers at startup in the Claude Agent SDK? TypeScript and Python, please.**

Filter the init message, the `system` message with subtype `init` that Claude Code emits at the start of each query, for the statuses `"failed"` and `"needs-auth"`. Those two mark servers that won't be usable. Inside your TypeScript message loop:

```typescript
if (message.type === "system" && message.subtype === "init") {
  const unavailableServers = message.mcp_servers.filter(
    (s) => s.status === "failed" || s.status === "needs-auth"
  );
}
```

In Python:

```python
if isinstance(message, SystemMessage) and message.subtype == "init":
    unavailable_servers = [
        s
        for s in message.data.get("mcp_servers", [])
        if s.get("status") in ("failed", "needs-auth")
    ]
```

Servers that are still `"pending"` aren't caught by this filter and need a later status check.